**The product analytics server bundled with the Data Analyst plugin in anthropics/knowledge-work-plugins is Mixpanel, correct?**

Not quite: the included server for product analytics is Amplitude. Mixpanel is named in the plugin's CONNECTORS.md, but under other options, together with Heap. In the Data Analyst plugin's files this category is written as the placeholder `~~product analytics`, which means whatever product analytics tool the user has connected. Because CONNECTORS.md states that any MCP server in a category works, a Mixpanel or Heap MCP server can fill that role. The difference is that Amplitude is the one the plugin includes, while Mixpanel and Heap are alternatives it lists.